**`ANTHROPIC_FEDERATION_RULE_ID` and `ANTHROPIC_ORGANIZATION_ID` in Claude Code**

`ANTHROPIC_FEDERATION_RULE_ID` carries the federation rule ID for Workload Identity Federation in Claude Code, and `ANTHROPIC_ORGANIZATION_ID` carries the organization ID for the same feature. The two environment variables are set together. If the federation rule is scoped to more than one workspace, also set `ANTHROPIC_WORKSPACE_ID` so that the token exchange knows which workspace to target. Both values in the example are placeholders.

```bash
export ANTHROPIC_FEDERATION_RULE_ID="your-federation-rule-id"
export ANTHROPIC_ORGANIZATION_ID="your-organization-id"
claude
```